A broadcast producer hears that a Korean home shopping company put AI into its product checks and wonders whether studio work is next. Oh Ju-young of Lotte Homeshopping predicted as much in Anthropic's case study: "We're transforming AI from a support tool to the primary engine of our quality systems." Oh Ju-young added, "What begins in QA will soon enhance everything from broadcast production to customer service." QA stands for quality assurance. The second statement was a forecast, not a reported result. At the time, Moni, the company's assistant built on Claude and the messaging platform Sendbird, handled partner inquiries and test validation.